**Q: I want my tiny screen to show whether Claude is busy, stuck waiting on me, or doing nothing. What does the desktop app send that I can use?**

The heartbeat snapshot, a JSON state message that the Claude desktop apps send under the Hardware Buddy BLE Protocol, carries these fields:

- `total`: count of all sessions
- `running`: sessions actively generating
- `waiting`: sessions blocked on a permission prompt
- `msg`: a one-line summary suited to a small display, such as `"approve: Bash"`
- `entries`: recent transcript lines, newest first, capped to a few

From these you can derive your three states. When `running > 0`, at least one session is generating. A value of `waiting > 0` means a permission prompt is blocking, and `total == 0` means nothing is open.